**Decision guide: picking a prompting technique**

Anthropic's guide "Best practices for prompt engineering for 2026", dated November 10, 2025, offers five questions for deciding which techniques a prompt needs.

1. **Is the request clear and explicit?** If it is not, work on clarity first.
2. **Is the task simple?** Use only the core techniques: be specific, be clear and provide context.
3. **Does the task require specific formatting?** Use examples or prefilling, which controls how the response begins.
4. **Is the task complex?** Consider prompt chaining, in which the work is split into sequential prompts and each output feeds the next.
5. **Does it need reasoning?** Use extended thinking, the Claude feature that automates structured reasoning, if it is available, or chain of thought, which means prompting the model to reason in steps before answering.

When the need is already known, the guide's selection table leads straight to a method.

| Need | Method |
|---|---|
| Specific output format | Examples, prefilling or explicit format instructions |
| Step-by-step reasoning | Extended thinking (Claude 4.x) or chain of thought |
| Complex multi-stage task | Prompt chaining |
| Transparent reasoning | Chain of thought with structured output |
| Preventing hallucinations (made-up information) | Permission to say "I don't know" |

Anthropic pairs these choices with a rule of restraint. Start simple, add complexity only when it is needed, and test every addition to see whether results actually improve. The guide gives two cautions in support: longer, more complex prompts are not always better, and a first prompt rarely works perfectly. By its standard, the best prompt is the one that reaches its goal reliably with the minimum necessary structure, and an advanced technique belongs in a prompt only when it solves a specific problem.